No refund reaches the original payment method when a lab with a prepaid annual Claude Team plan moves to research pricing in the middle of its term. The value of the remaining, unused part of the term is kept instead as an account credit on the billing account of the workspace. This is how prepaid time is treated for a verified group that applies the Claude Team plan for scientists discount to an annually billed Team plan.